Hugo, a technical writer, enabled several add-ons and saved workflows on his claude.ai account and now can't recall which ones are on. He keeps a text file listing them, but it is out of date.

Claude Code can look this up with two tools. `ListPlugins` lists the plugins enabled for his claude.ai account, and `ListSkills` lists the skills, reusable prompt-based workflows, enabled for that account. The two tools share the same availability. Each requires a cloud session or the desktop app, and neither is available on third-party providers. Hugo opens Claude Code in the desktop app and asks which plugins and skills his account has enabled. A coworker whose company runs Claude Code through a third-party provider would not have either tool.